**Decision guide: how should an MCP server expose each skill?**

You run a Model Context Protocol (MCP) server with Agent Skills, meaning directories that contain a `SKILL.md` of workflow instructions. SEP-2640, the Skills Extension proposal created 2026-04-23, leaves you room to choose how visible each skill is. The proposal is Final and retained as a historical record, so confirm details against the current MCP specification.

**Must every skill be enumerable?** No. Any skill's URI can be fetched with `resources/read`, listed or not.

**Your catalog is small and fixed.** Return the skills from `skills/list`. This is one of the two discovery mechanisms, and each server that declares the extension implements it.

**Your catalog is large, produced on demand or impossible to enumerate.** Keep `skills/list` and return a partial listing or an empty one, which is allowed in these cases. Hosts MUST NOT conclude from a short or empty result that you serve no skills.

**You want to call attention to a particular skill.** Mention its URI, such as `skill://git-workflow/SKILL.md`, in the server's instructions. This pointer is the second discovery mechanism and is optional.

**A host has a URI and needs metadata or digests.** The method for this is `skills/get`, which is retrieval and not discovery. It returns the entry for a single skill regardless of how the host learned the URI, and it covers skills that your listing never mentions. Every server declaring the extension implements it.

| The host needs | It uses |
| - | - |
| The skills a server chooses to list | `skills/list` |
| One skill's metadata and digests | `skills/get` |
| The content at a skill URI | `resources/read` |